**Claude Docs Export: Questions and Answers**

*Which plans include Claude Docs?*
Claude Docs can be used on the Free, Pro, Max, Ultra, Team, and Enterprise plans.

*What changed on December 2, 2026?*
Anthropic stated that people you share Claude Docs with can now export most of those docs at any access level. Recipients outside your organization are included.

*Where did Anthropic record the change?*
It appeared in the claude.com changelog, dated Dec 2, 2026. The entry lists Claude as the product and Artifacts as the feature.

*How does an export work?*
A person clicks Export on the doc and then selects a format.

*What formats can be chosen?*
Six options are listed: Word, PDF, Markdown, HTML, plain text, and Google Docs. Someone who wants a copy in Google Docs picks that option from the same Export menu as someone who wants Markdown.

*Can every shared doc be exported?*
Anthropic's announcement says most shared docs, so the ability should not be described as covering all of them.

*Where is more information?*
The Help Center holds further details on Claude Docs, according to Anthropic's changelog entry.